Error handling in a Kotlin client for the Model Context Protocol (MCP) follows several recommended practices. Errors should be modeled explicitly with Kotlin's type system. Calls to external tools and APIs belong in `try-catch` blocks wherever an exception is possible. Messages shown on failure should be clear and meaningful. Network timeouts and connection issues should be handled gracefully. The tutorial client's chat loop shows the `try-catch` pattern around the function that queries Claude:

```kotlin
try {
    val response = processQuery(message)
    println("\n$response")
} catch (e: Exception) {
    println("\nError: ${e.message}")
}
```